An antiques marketplace has an agent that researches items and writes listings, calling lookup tools over and over. To limit spending, a timer kills the process after two hours, which often leaves half-written listings and no record of what remains.

A softer stop can be built on threshold compaction, the Messages API beta (`compact-2026-01-12`) that summarizes older context when input tokens reach a trigger. Total token consumption can grow significantly over many tool-use iterations. Setting `pause_after_compaction` to true in the `compact_20260112` edit makes the API pause after generating the summary and return the `compaction` stop reason.

The client keeps its own counter of these pauses and multiplies it by the trigger threshold to estimate cumulative usage. Once the estimate reaches the total token budget, it adds a user message asking the model to wrap up and summarize the final state, so the task concludes gracefully.